Natural conversation with Claude can drive a Gradle build or test run, the management of an emulator or device over ADB, a screenshot capture, or an analysis of logcat output. The same conversation can automate interactions with an app's UI, which happens through accessibility services. The Claude marketplace plugin that offers all of these Android capabilities is the MCP server Replicant MCP.